**"Microsoft Foundry authentication failed" in Claude Code. Meaning?**

Microsoft Foundry responded to Claude Code's request with a 401 or a 403. Either the Azure credential sent with the request was rejected, or the identity behind that credential has no access to the Foundry resource. Both statuses lead to the same leading phrase, while the hint after it depends on your setup. A typical version reads:

```text
Microsoft Foundry authentication failed · refresh your Foundry credential (ANTHROPIC_FOUNDRY_AUTH_TOKEN, ANTHROPIC_FOUNDRY_API_KEY, Azure sign-in for Entra, or your proxy token) and retry · if credentials are current, check access to the Foundry resource · API Error: 401 ...
```

Claude Code has used this wording since v2.1.273.